The "Sign in with Claude.ai" link in a Claude login email behaves differently depending on where it is clicked. On the same device that requested the email, the link redirects automatically to the logged-in Claude account. On a different device, such as a phone when the request came from a web browser, the link generates a verification code instead. That code has to be entered on the original device that requested the login email.